**Q: My understanding is that the Risotto plugin for Claude is read-only, so I'd still have to switch over to Risotto to close or escalate a request. Is that right?**

No, the Risotto plugin does more than read. According to its Claude marketplace listing, you can resolve, escalate, and comment on requests without leaving your client. The listing describes this as "making Risotto a native part of how your agents triage and act on requests, with scoped permissions and full audit logging built in." So, by the listing's account, agents can take action on requests, and scoped permissions and full audit logging come built in. The tools that correspond to those actions are resolve_ticket, escalate_ticket and add_comment.